**What `beta_` in a Terraform resource name means**

The `beta_` part of a type name such as `anthropic_beta_agent` or `anthropic_beta_vault` tells you that the Anthropic Terraform provider calls a beta API for that type. Any beta header required on every call to that API is added by the provider, with nothing for you to configure. Other headers are yours to supply. If one argument depends on its own beta header, for instance, list that header in the type's `betas` argument. Not every type has `betas`.